"AI Fluency for educators" on Claude Academy recommends two things of its learners. The first is active teaching or curriculum development responsibilities. The second is access to an AI chat tool for hands-on practice. Claude.ai is the tool shown in the course's examples, but it is not required, because any chatbot will work.